# How to smoke-test a local MCP server with curl

An MCP server is a program that offers Claude tools it can call. When you have just written one, check it on its own first: start it, send it MCP requests by hand with `curl`, and bring in Claude only after it answers. The example here is `server.mjs`, a one-file JavaScript server built with the MCP TypeScript SDK (verified with `@modelcontextprotocol/sdk` 1.30.1 on Node.js 22). It offers one tool, `roll_dice`, over Streamable HTTP, where every MCP message arrives as a POST to `/mcp`.

**1. Start it.** From the `mcp-quickstart` folder:

```bash
node server.mjs
```

Expect `quickstart-server listening on http://localhost:3000/mcp`. The process has to stay up, so leave that terminal alone and open a second one. The message `failed to listen on 3000` means another program holds the port; stop that program and run the command again.

**2. Ask for the tool list.** Claude sends `tools/list` when it connects to a server, and you can send the same request:

```bash
curl -sS -X POST http://localhost:3000/mcp \
  -H 'Content-Type: application/json' \
  -H 'Accept: application/json, text/event-stream' \
  -d '{"jsonrpc":"2.0","id":2,"method":"tools/list","params":{}}'
```

Keep both headers. The `Accept` header is required, and a request that lacks it gets `406 Not Acceptable`.

**3. Read the reply.** The answer is a single server-sent event: an `event: message` line followed by a `data` line. That `data` line holds a JSON-RPC result whose `tools` array gives each tool's `name`, `title`, `description` and `inputSchema`. You should find `roll_dice` with the title `Roll dice` and the description and schema you wrote.